File checks extend Inference hooks for Claude Enterprise to uploads, in beta. They execute on Anthropic's servers and, with **Check files** on, fire the `file` event before a covered file is stored. Coverage is partial: only some uploads on claude.ai are checked. The organization's AI security server, which allows or denies, gets the file's metadata and sensitivity labels. The whole file is included only after an Owner turns on **Send file content**.